Noor, chief of staff at a software company, hears two complaints. The backend developers want a stronger starting model, while the team that drafts weekly status updates has a costly option in its list that adds little to its work. One company-wide choice pleases neither.

Task fit is one of the two main reasons, alongside spend, to set model defaults or restrictions in Claude Enterprise. Coding teams may get more from starting on the most capable model, and a team doing routine drafting may not need that level of capability.

Both tools work per role. A default model on the developers' custom role starts them on the model that fits their work. A restriction on the drafting team's custom role keeps the costly model out of their model picker, since that group won't gain significant benefit from it.